**Q: Can the Claude apps gateway hand our MCP servers to the whole team so nobody has to add them manually? Would that wipe out their own servers?**

It can, for remote servers. The `managedMcpServers` key in a Claude apps gateway policy's `code` or `cli` block provides remote MCP servers to every developer the policy matches. These come alongside the servers developers add themselves. Only the `http` and `sse` types are supported.

The key requires Claude Code v2.1.259 or later in two places: on the gateway server and on the clients. An earlier client ignores the key, so if someone doesn't see the servers, check their Claude Code version. The Claude Code CLI, not the gateway, is what enforces this setting.